**Verified review and test access in the Claude connectors directory**

Verified review in the Claude connectors directory includes a hands-on test of the connector. When the connector needs sign-in, a reviewer emails the developer to ask for test access, so the developer should have a test or sandbox account prepared. Community listings are different: they don't need a test account. Credentials for the reviewer don't belong in the developer portal.